**Security restrictions on skill frontmatter**

The security restrictions in Anthropic's "The Complete Guide to Building Skills for Claude" forbid two things in a skill's frontmatter, the YAML header of SKILL.md. One is XML angle brackets (`<` and `>`). The other is a skill name containing "claude" or "anthropic", which are reserved. The guide gives its reason directly: "Frontmatter appears in Claude's system prompt. Malicious content could inject instructions."